**New here. Where in the Claude Console do I start if I want a Managed Agents session to reach an MCP server behind my tunnel?**

Begin at the Sessions page, `platform.claude.com/sessions`, once your tunnel stack is running. Use the workspace picker in the sidebar to switch to the workspace that holds the tunnel, then click **Create session**.

In the **Agent** dropdown menu, select **Create new agent** and fill in the **Name** field. Don't pick an agent you already have: this dialog box can add MCP servers only to a new agent. From there, you add the tunneled server under **MCP servers**. MCP tunnels, which route traffic to MCP servers in your private network, are in research preview on Claude Platform.